A repeat of `schema_enforcement_failed` after a resend shifts attention from retrying to the request itself. Claude Opus 5.6 and Claude Sonnet 5.6 give this `stop_reason` when structured output never matches the JSON schema, so compare the prompt with the schema and confirm that both ask for the same keys and values. If the input has no value for a required field, or is a case the schema cannot express, further Claude API calls rarely help. Log that request or pass it to a person.